**Background subagents and Claude in Chrome in Claude Code 2.1.198**

Subagents, the agents to which Claude delegates tasks, run in the background by default as of Claude Code 2.1.198. Claude keeps working while they run and receives a notification when they finish. Before this version the behavior was on a gradual rollout. Release 2.1.198 also marked Claude in Chrome as generally available.